**Q: Vector search handles our FAQ nicely, yet the Claude bot can't tell a customer what's on their policy today. Do I need better embeddings?**

Better embeddings aren't the fix. Embedding-based Retrieval Augmented Generation (RAG), which fetches relevant stored information by vector representation, is not sufficient for queries that need real-time information such as account balances or policy details.

Use tool use instead. With client-side tool use on the Claude API, Claude signals which tool to call and with what arguments, your application runs it, and the live result feeds into Claude's response. Typical support tools look up customer information, retrieve order details, or cancel orders on the customer's behalf. Anthropic's cookbook recipe "tool use: customer service agent" outlines the approach.